A new hire at a furniture retailer is asked to prototype a Claude-powered product search. He signs in to the Claude Console, opens the API keys page, and finds the **Create key** button greyed out. A colleague on another team says that for her the button doesn't appear at all.

Creating a Developer API key, the secret that lets code call the Claude API, requires a role that allows it. A missing or disabled **Create key** button has two possible explanations: the person's role might not permit creating keys, or an organization admin might have turned off key creation.

To work out which applies and what to do next, he checks "Who can create which key" on Claude Platform's Developer API keys page, which lists the roles that can create keys. That same check is worth doing before starting the creation steps.